**Deciding which MCP tool failures to show the model**

A developer building a Model Context Protocol (MCP) client chooses which failed tool calls the language model sees. Feedback such as an invalid date lets the model correct itself, so MCP version 2026-07-28 says clients SHOULD pass it along. A failure like an unknown tool name has a lower chance of leading to recovery, and forwarding it is optional (MAY). The first kind is a tool execution error, marked `isError: true` in the result, and the second is a protocol error, returned as a JSON-RPC error.